The Anthropic SDK client's authentication token, passed when you build the client, is where a Linked billing customer's OAuth access token belongs (Claude Platform OAuth, beta). A client set up this way sends only that token, even if `ANTHROPIC_API_KEY` happens to be set in the process. The environment variable `ANTHROPIC_AUTH_TOKEN` doesn't give the same protection. An SDK client that reads the token from there sends the API key in the token's place, and the Claude API then authenticates with the key, so the request isn't limited to that customer.